**How do I calculate a compaction `trigger` for Claude Haiku 5.5? Is 100,000 right, since that's where pricing changes?**

Go lower. On the Messages API, a Claude Haiku 5.5 prompt past 100,000 tokens makes every token of the request cost 5 times as much, output included. With compaction at a token threshold, set `trigger` a little below 100,000 minus your prompt's largest growth between requests. For a prompt that grows by at most 20,000 tokens, that means a little under 80,000.

The default, 150,000, is well above the pricing mark. In Anthropic's test with 10,000-token turns, a `trigger` of 90,000 cost 70% less per request than the default. That result is directional, so measure your own growth between requests.